`transcripts_storage`, a member of `inference_data_privacy` on a Claude Admin API workspace, directs Transcripts and Safety Cases to a customer-owned Amazon S3 bucket under Enterprise Frontier Safeguards (EFS, beta). Give it type `external` and the same ID as `safeguards_storage`, the field for Sealed Safety Data. The bucket has to be one that can receive those files. The Claude Console labels the setting **Safety Case and Transcript storage**. An attach or Create Workspace request that fails with `transcripts_storage_required` must be sent with this field set as well.